Imagine a Claude API cost report with a batching diff and a tool-search diff, where the user approved measurement runs for batching only. The batching change can be put in place and tested, while the tool-search change is written up but left unapplied. A tag on each diff records the difference: batching reads *applied and measured* and tool search reads *proposed*. The third tag available in `/claude-api cost-optimize` reports is *needs an eval*.